`$client->beta->messages->create()` is the Anthropic PHP SDK method that accepts server-side refusal fallbacks for the Claude API. A refusal fallback is a model that handles a request the first model refused. The method needs two extra arguments. `fallbacks:` takes an array whose entry has a `model` key, and `betas:` lists the beta header `server-side-fallback-2026-07-01`.

```php
$message = $client->beta->messages->create(
    model: 'claude-fable-5-2',
    maxTokens: 16000,
    messages: [
        ['role' => 'user', 'content' => 'What is the capital of France?'],
    ],
    fallbacks: [['model' => 'claude-opus-4-8']],
    betas: ['server-side-fallback-2026-07-01'],
);
```